**Q: How can Anthropic offer zero retention on Claude's most capable models? Where does the safety data go?**

It goes to you. Enterprise Frontier Safeguards (EFS), currently in beta, gives eligible organizations Zero Data Retention (ZDR) on Claude's most capable models. Anthropic doesn't retain your prompts and responses, and the Sealed Safety Data is written to storage that your organization owns.

EFS has two parts, and it includes both. One is that customer-owned storage. The other is review of Safety Cases by people at your own organization. A workspace on Anthropic-managed storage isn't on EFS, since Anthropic stores encrypted copies of its prompts and responses.